**Q: I'm new to this, so forgive me if it's obvious. I assumed that to get a chart of our Gusto numbers out of Claude, I'd have to export a file from Gusto first and then upload it. Is that how the Gusto plugin works?**

No, an export isn't needed. According to its listing in the Claude marketplace, the Gusto plugin works with "no exports or tool-switching required," since it connects Claude to your Gusto account. The listing names three things that you can do once connected: ask questions in natural language, build custom reports, and create charts. It describes the purpose as uncovering trends and insights in your Gusto data, meaning your payroll and people data.